# Worked example: weighted Reciprocal Rank Fusion by hand

Reciprocal Rank Fusion merges two ranked lists by position. The Claude Cookbook guide "Enhancing RAG with contextual retrieval" (September 13, 2024) applies a weighted form in its Python function `retrieve_advanced(query, db, es_bm25, k, semantic_weight=0.8, bm25_weight=0.2)`. The function joins semantic search from `ContextualVectorDB`, an embedding store, with BM25 keyword search in Elasticsearch. Its weights are tunable defaults.

The real function pulls 150 candidates from each retriever (`num_chunks_to_recall = 150`), names each chunk by `(doc_id, original_index)`, and removes duplicates from the combined lists. For illustration, shrink the lists and use letters for those tuples:

- Semantic order: A, B, C
- BM25 order: B, D

The deduplicated union is A, B, C and D. Each chunk is scored like this:

```python
score = 0
if chunk_id in ranked_chunk_ids:
    index = ranked_chunk_ids.index(chunk_id)
    score += semantic_weight * (1 / (index + 1))
if chunk_id in ranked_bm25_chunk_ids:
    index = ranked_bm25_chunk_ids.index(chunk_id)
    score += bm25_weight * (1 / (index + 1))
```

| Chunk | Semantic term | BM25 term | Fused score |
|---|---|---|---|
| A | 0.8 × 1/1 = 0.8 | none | 0.8 |
| B | 0.8 × 1/2 = 0.4 | 0.2 × 1/1 = 0.2 | 0.6 |
| C | 0.8 × 1/3 ≈ 0.267 | none | ≈ 0.267 |
| D | none | 0.2 × 1/2 = 0.1 | 0.1 |

No similarity value or raw BM25 score entered the calculation, and a list that omits a chunk contributes nothing to it.

Sorting in descending order gives A, B, C, D; equal scores would be settled by `doc_id` and then `original_index`. The function next overwrites the scores with `1 / (index + 1)` for the final order: 1, 0.5, about 0.333 and 0.25. With `k=2`, the caller receives A with `score` 1 and B with `score` 0.5, not 0.8 and 0.6.